Omar's tally widget, made for him by Claude for iOS, counts sales calls toward a goal of six. His manager raised the target, and Omar assumes he must build a new one.

He can change the existing widget by returning to the chat where it was made and writing, "Set the goal to 10." Alternatively, he opens the widget in Artifacts and types the change in the box at the bottom, which starts a new chat. A widget that fails to load may show "Fix with Claude."

The new version usually installs by itself. If it needs more access, or changes a widget that gets its content from a scheduled task or a chat, the widget shows "Update." Omar taps it, then taps "Allow" or "Update" in the Claude app. Custom widgets are in beta on the Pro, Max, and Ultra plans.